**`id` works for files. Same for artifacts?**

*I wrote one helper that passes `entry.id` to the Compliance API for every download. Fine for all three arrays?*

For two of them. A message from Get chat messages (Claude Enterprise organizations) lists downloadable entries in `files`, `generated_files` and `artifacts`. Each array has a content endpoint, and you send the entry to the endpoint for the array it came from.

The identifier differs by array:

- Entries in `files` are downloaded by `id`.
- Entries in `generated_files` are downloaded by `id`.
- Entries in `artifacts` are downloaded by `version_id`, not `id`.

Artifacts are versioned documents, and each revision has its own `version_id` under a shared `id`. Give your helper the array name so it can pick both the endpoint and the identifier.